# How to turn your own editing into a Claude skill

A skill is a set of written instructions that Claude opens when a job matches it. These steps, taken from an exercise in the Claude Academy course AI Fluency for Scientists (beta), produce a skill that edits a paragraph for clarity, with rules drawn from your own editing.

**1. Do the work yourself.** Take a poorly written paragraph and rewrite it without help.

**2. Give Claude both versions and ask for the rules.**

```text
Here is a poorly written paragraph:

[the original]

Here is my better rewrite of it:

[your rewrite]

Can you extrapolate the implicit rules I followed when rewriting this paragraph?
```

**3. Correct the rules.** Read what Claude proposes and decide whether you agree. Tell it which rules to change, which to drop and which to add. This step comes before the skill is made.

**4. Ask for the skill in the same chat**, naming the phrase that should trigger it:

```text
Make a skill so that when I say "edit for clarity" it follows those rules.
```

If Claude can't save skills for you, ask it for a step-by-step guide instead.

**5. Look at what was made.** Still in that chat, send:

```text
Show me a diagram of the skill where I can see the instructions written as markdown.
```

Read the instructions, and give Claude any feedback that would improve them. After that, the skill is ready to be tested on a second paragraph in a new chat.